Mei-Ling, a backend engineer at a tutoring company, is porting an old token-reporting job to a different HTTP library. The new library makes her list every header by hand, and she isn't sure how the key and the version were being sent.

Her job calls Get Messages Usage Report, the legacy endpoint for an organization's Messages API usage, on `api.anthropic.com`. Anthropic's curl example for it sends two headers. The API key travels as a bearer token in `Authorization`, and the API version goes in `anthropic-version`:

```bash
curl -G https://api.anthropic.com/v1/organizations/usage_report/messages \
    -H 'anthropic-version: 2026-10-21' \
    -H "Authorization: Bearer $ANTHROPIC_API_KEY" \
    -d 'starting_at=2024-10-30T23:58:27.427722Z'
```

She copies `Authorization: Bearer $ANTHROPIC_API_KEY` and `anthropic-version: 2026-10-21` into the new client. Since the endpoint is part of the legacy Usage and Cost API, any new integration she writes should call `GET /v1/organizations/analytics/usage`.